**Q: Once Anthropic issues a Claude Tag identity token, what happens to it? Is it just sent along with every request?**

What happens depends on the Federated agent access connection type. A gateway verifies the identity token directly. AWS or Google Cloud exchanges it for a short-lived cloud credential. Your authorization server exchanges it for an access token. Agent Proxy, which handles requests leaving Claude's sandbox for your connected systems, then attaches the result to Claude's request and forwards it. AWS is the exception in that last step: Agent Proxy signs the request with the exchanged credential instead of attaching it, and then forwards the signed request.